The Claude Code VS Code extension needs version 2.1.336 or later when its panel won't move past the sign-in screen in an Enterprise Admin Console organization that uses a gateway. A gateway here is the connection on the console's **Connection** page that receives model requests. The developer resolves the stuck panel by updating the extension to that version or a newer one.